`ANTHROPIC_IDENTITY_TOKEN_FILE` points at the projected token file in a Kubernetes pod that uses Claude API Workload Identity Federation (WIF). A read-only mount at `/var/run/secrets/anthropic.com` and `path: token` produce the value below.

```yaml
env:
  - name: ANTHROPIC_IDENTITY_TOKEN_FILE
    value: /var/run/secrets/anthropic.com/token
```

Four more variables go with it: `ANTHROPIC_FEDERATION_RULE_ID`, `ANTHROPIC_ORGANIZATION_ID`, `ANTHROPIC_SERVICE_ACCOUNT_ID` and `ANTHROPIC_WORKSPACE_ID`. The workspace variable is required when the federation rule covers multiple workspaces.